**Storage in "Knowledge graph construction with Claude"**

Everything in the Claude Cookbook guide "Knowledge graph construction with Claude" runs in memory, and no database is involved. Its Python setup imports the networkx library:

```python
import networkx as nx
```

When more scale is needed, the same techniques transfer directly to Neo4j, Neptune, or an adjacency table in Postgres.